An overnight job at a bookshop chain has a Claude Managed Agents (beta) agent reconcile supplier price lists. One morning the log shows that the bulk work ended, followed by `session.status_idle` with `retries_exhausted`, and the developer can't decide whether to call it a success.

That stop reason means the agent gave up on an error. The bulk work was a dynamic workflow run, whose end reaches the agent as an ending notice. A `retries_exhausted` idle can come before or after the agent read the notice, and the idle doesn't say which, so it doesn't count as done.

What happens next settles the response. If the session goes `running` again on its own, the agent is taking its turn on a notice, and the job waits for the next idle. Otherwise the job treats it as a failed agent turn: it sends a `user.message` to let the agent go on, or reads each run's result from its `workflow_run.status_ended`.